Two similar-sounding project settings exist in Claude Desktop on 3P (third-party), under different keys. "GCP project ID" is one of the Vertex keys, `inferenceVertexProjectId`, whereas "Google Cloud project ID" is `inferenceAnthropicGoogleCloudProjectId`, which lies outside the `inferenceVertex*` group. The setting named "Claude workspace ID" shares that second prefix, as `inferenceAnthropicGoogleCloudWorkspaceId`. The project ID and workspace ID keys with this prefix are Connection settings badged for Admin Console deployments.